The AI Social Hub by MakeBox plugin, listed in the Claude marketplace, includes two components. The first is AI Social Hub, a connector that connects to social.makebox.ai. The second is named social-workflow, and it helps authorized users with social content, customer conversations, bookings and sales where the connector exposes those tools.